**How to verify certificate health when Argo CD manages a Claude Enterprise MCP tunnel**

Argo CD doesn't have its own instructions for every tunnel task. Wherever it has none, follow the Helm instructions, a rule that also covers `kubectl apply` and Kustomize. Unless a step says otherwise, Helm commands use `values.yaml` and the name `mcp-tunnel`.

**Step 1: confirm that automatic renewal applies.** It does with the setup token or "Your own CA" certificate option. A daily renewal waits until the server certificate has 30 days or less remaining, then signs a new one with the install's certificate authority (CA). It uses no token and makes no API call, and the install's proxy keeps running without a restart. With "Your own server certificate", skip the remaining steps and renew the certificate yourself.

**Step 2: print the server certificate's end date.**

```bash
kubectl -n mcp-tunnel get secret mcp-tunnel -o jsonpath='{.data.tls\.crt}' | base64 -d |
  openssl x509 -noout -enddate
```

The command reads `tls.crt` from the `mcp-tunnel` secret in the `mcp-tunnel` namespace. For an install with a different install name, put that name in both places.

**Step 3: judge the date.** Suppose it is 12 days away. That is closer than the roughly 30 days that working renewal maintains, so the certificate didn't renew. A past date means that it expired. Suppose it is 60 days away. That proves nothing yet, so check again when it is under 30 days away. Repeat these steps for every install of the tunnel stack.

**Step 4: with "Your own CA", plan the CA replacement.** Do it more than 90 days before the CA expires. The 30-day warning on the tunnel's page in claude.ai arrives too late for this option.